**Briefing: three designs Anthropic advises against in commerce agents**

In a guide published on September 2, 2026, Anthropic's Ali Shazal and Matthew Koen describe how to build commerce agents on Claude, agents that help people buy and sell across an online catalog. Three common approaches draw specific objections.

The first is giving the agent a tool for saving facts to memory. For a latency-sensitive agent, the authors object that every save happens inside a turn the user is waiting on. Unless the entire store is already in context, updating or deduplicating requires a prior read, which costs a round of its own. The tool also gives the agent an extra decision each turn, and Anthropic's evals showed that competition for attention as missed memories. The recommended alternative, writing memory asynchronously, adds no conversational latency and scored 13% higher fact recall on Anthropic's internal commerce memory eval suite.

The second is relying on the prompt to enforce safety. The prompt is where safe behavior starts, but a single injection or bad sample can cause a rule to be skipped, and failures in commerce are financial and often irreversible. Enforcement goes in the harness, the code surrounding the model, with each rule defined once, shared by every runtime, and applied to consumer and merchant agents alike.

The third is measuring quality with simulated-user evals, where a second model acts as the user and a judge scores the full conversation. Pairing two non-deterministic systems demands bigger samples, raises the cost per trial, makes judging harder, and leaves failures difficult to attribute. The method keeps a role in finding coverage gaps and giving a general vibe check. Cases it uncovers are then written as snapshots, which are tests that start from a directly constructed conversation state.